**Q: My sense is that, when `build-agent` is learning a task, asking about past failures and hard limits matters more than asking where the owner started. Is that how Anthropic's Small Business plugin sees it?**

That matches the guidance. The capture guide in the plugin's `build-agent` skill lists five questions for Claude to ask an owner and singles out two as mattering most: "What went wrong the last time this went badly?" and "What would you never want this to do on its own?" The first reveals the failure mode and the second reveals the hard limit. In the guide's words, those two things "are what turn a fragile automation into one the owner will let run unattended." The other three, including "What did you open first?", remain on the list of useful questions.